**When does the `code_execution_tool_result` show up?**

*Impatient asker:* I answered the first tool call from Claude's code and got another `tool_use` back instead of output. I thought results came after each call.

*Answer:* The completion block comes once all tool calls are satisfied and the code has finished. In programmatic tool calling on the Claude API (`code_execution_20260120` or later), a script can pause several times before that. Completion looks like this:

```json
{
  "type": "code_execution_tool_result",
  "tool_use_id": "srvtoolu_xyz789",
  "content": {
    "type": "code_execution_result",
    "stdout": "Analysis complete. Top 5 customers identified from 847 total records.",
    "stderr": "",
    "return_code": 0,
    "content": []
  }
}
```

The outer `content` is an object of type `code_execution_result`, holding `stdout`, `stderr`, `return_code` and its own `content` array.